Security researchers who discover a vulnerability in Anthropic's personal agent should submit it on HackerOne, where Anthropic takes reports for its public bug bounty program. Valid reports are rewarded, and good-faith research receives safe harbor under the company's responsible disclosure policy. The program's scope includes Claude Duet, so findings about that agent belong there.